The feature path in Claude for Manufacturing's quote-build skill calculates cut time for each feature from the cutting data for the material and tool class, in three steps:

spindle speed = SFM × 3.82 ÷ tool diameter
feed = speed × chip load × flutes
time = cut length ÷ feed

Tool diameter, flutes, stepover and depth of cut are assumptions and are named on the operation, because what the estimator confirmed at Gate 3 was the operation list, not the tooling.